A developer for a travel-planning service wants a compact bar under the video that shows the most recent spoken line, its translation, and labels naming both languages. She does not need the whole history. The transcription client of the Zoom Video SDK for Web, obtained with `client.getLiveTranscriptionClient()`, has four getters for this, described in the Zoom plugin for Claude:

```javascript
const latest = transcriptionClient.getLatestTranscription();
const latestTranslation = transcriptionClient.getLatestTranslation();

const transcriptionLang = transcriptionClient.getCurrentTranscriptionLanguage();
const translationLang = transcriptionClient.getCurrentTranslationLanguage();
```

The first pair returns the latest transcription and the latest translation. The second pair returns the languages currently used for transcription and for translation. Her bar takes its text from `getLatestTranscription()` and `getLatestTranslation()`, and its labels from the two `getCurrent...` calls.